**When token usage figures stop changing**

Usage from October 1 can still shift until roughly November 7. The window is tied to the calendar month, not the individual day: late events and reconciliation may revise a figure until about a week (7 days) after its month ends. New data typically lands on a 4-hour cycle. These timings apply to Get Token Usage By Dimension, the Claude API endpoint at `GET /v1/organizations/analytics/usage`, which is in beta and returns a 400 error for organizations with HIPAA readiness enabled.